**No underlines from Claude Code spellcheck. How do I debug it?**

Leave the `spellcheck` setting turned on and launch Claude Code in debug mode:

```bash
claude --debug
```

Type a word in the prompt input, then open the debug log at `~/.claude/debug/<session-id>.txt` and find the lines tagged `[spellcheck]`. One of them tells you which checker program (aspell, hunspell, or ispell) Claude Code started, or lists the programs it searched for without finding. The lines after it give the reason checking stopped, so you can tell a missing checker from one that failed twice in a row or answered too slowly three times.